Developers checking which Python release they need for working with message threads should look for 2026-10-23, the date Anthropic's Python SDK first added support for them. Two releases shipped that day, and the one carrying message threads was version 2.2.0, which also brought usage and cost reports by dimension. Version 2.3.0, published the same day, added Claude Tag endpoints instead.